**Q: Can the overnight pulse update our plant profile?**

It can't. The morning-plant-pulse chain in the Claude for Manufacturing plugin never touches the `## Plant context` block, which holds plant settings such as the production-day range that the run reads. Changing that block takes two turns of conversation and an approval. The pulse is built to run unattended, so nobody is present to give that approval. The chain therefore reads the block when it exists and leaves it exactly as it found it.